Tomás is a mobile developer tracking down a login bug. His repository also holds design assets, old scripts, and a marketing site, and he is unsure how much of it Claude needs.

For a repository added to a Claude project through the GitHub integration, the advised practice is thoughtful file selection: include the files central to the task and stay within token limits. A project is a workspace whose chats share background documents, and only a private, unshared project accepts repository content.

For this bug, Tomás uses the file browser to choose the authentication folder and the code that calls it, leaving the marketing site unticked, and then selects **Add files**. When the next task concerns a different area, he selects the repository in project knowledge, changes the chosen files and folders, and selects **Update**.